**Test plan: verifying a Files API client after the beta header is removed**

*Scope.* The client calls the Claude Files API over HTTP and is dropping `anthropic-beta: files-api-2025-04-14`. The API is out of beta, so the header is not required. There is no forced cutover: the current build keeps working with the beta response shapes, and the release can wait until these tests pass.

| Test | Action without the header | Expected result |
| --- | --- | --- |
| List shape | List files | The body is `{ data, next_page }`, not `{ data, has_more, first_id, last_id }`. |
| Paging | Send `next_page` back as `page` | The next page is returned. |
| Old cursors | Send `before_id` or `after_id` | The API returns a 400 error. |
| Known set | Send up to 100 `ids[]` | One page is returned. |
| Type detection | Upload with no `Content-Type` on the file part | The upload is accepted and the type is detected. |

*Notes.* The type detection case is new behavior for this client, since `Content-Type` is required under the beta header. SDK-based clients can replace the manual paging loop with auto-pagination helpers.

*Expired-file case.* Use a file whose `expires_at` timestamp has passed and check four outcomes. A Messages request that references the file fails before inference. `GET /v1/files/{file_id}/content` returns 404. `GET /v1/files/{file_id}` still returns metadata, which remains readable for up to 30 days. The file also still appears in list responses during that window, so confirm that the client filters it out by comparing `expires_at` with the current time.